An antiques auction house gets a provenance summary from a claude.ai chat, and a developer wants to list the websites consulted. The chat shows Claude passing the job to a helper and receiving an answer, with no lookups in between.

That helper is a subagent, to which Claude delegates work during a session in the cloud. Get chat messages in the Compliance API (Claude Enterprise) includes the delegation, its result, and the files and artifacts the subagent creates or sends. The subagent's other tool calls, connector and web calls among them, are in the remote session transcript.

Two cautions apply when reading that transcript. The calls there are not marked as a subagent's, so no label separates them from the rest. Calls made inside a skill, or inside another subagent that the subagent runs, are not always returned, so the website list may be incomplete.